When a reply from Claude looks half right, a community theater's box-office assistant keeps the good part, runs whichever seat-booking action it finds, and stores the turn. That salvage habit is wrong for one kind of reply. Structured outputs, the Claude API feature that shapes responses to a JSON schema, can in rare cases yield a response that doesn't match. On models later than Claude 5.5, the API can mark it with `stop_reason: "schema_enforcement_failed"`.

The whole response should then be discarded. Its tool calls aren't run, even ones that look complete, and it isn't appended to the conversation history. The assistant goes back to the messages it had before the call and resends the request from its own code. The safe rule is to parse JSON only at `end_turn` and a strict tool's input only at `tool_use`.